"max_tokens", when it appears as the stop reason of a Claude response on Amazon Bedrock, means that generation hit the output limit. The stop reason is the explanation that accompanies every response, available in Python as `response["stopReason"]`. This value differs from "end_turn", which marks a response that the model finished, and from "tool_use", which marks a request to call a tool.